# Questions and Answers on Zoom Canvas API Rendering for Windows

These answers reflect the Windows video rendering example in the Zoom plugin's Video SDK skill (`partner-built/zoom-plugin` in `anthropics/knowledge-work-plugins`). The Canvas API lets the Zoom Video SDK draw a user's video into a window once that window is subscribed.

**Which fail reason codes can a canvas subscription report?**

| Code | Reason |
|---|---|
| 0 | None |
| 1 | HasSubscribe1080POr720P |
| 2 | HasSubscribeTwo720P |
| 3 | HasSubscribeExceededLimit |
| 4 | HasSubscribeTwoShare |
| 5 | HasSubscribeVideo1080POr720PAndOneShare |
| 6 | TooFrequentCall |

**The log shows reason 6. What should change?** TooFrequentCall means that the application is making subscription calls too frequently. Adding `Sleep(200)` between the calls is the fix that the example gives.

**What do reasons 3 and 5 mean?** Both concern limits. HasSubscribeExceededLimit (3) indicates too many subscriptions, while HasSubscribeVideo1080POr720PAndOneShare (5) is listed as a subscription limit reached.

**Why is part of the picture cut off?** Check the aspect option. `ZoomVideoSDKVideoAspect_FullFilled` fills the window for full coverage and may crop, and `ZoomVideoSDKVideoAspect_PanAndScan` applies a smart crop.

**Why are there bars around the video?** `ZoomVideoSDKVideoAspect_LetterBox` uses black bars to preserve the aspect ratio. `ZoomVideoSDKVideoAspect_Original` letterboxes or pillarboxes the image so that the full video is shown.